# Glossary: tool approval terms in Claude Managed Agents (Python)

These terms appear in Python clients that answer tool calls through `client.beta.sessions.events`.

**Custom tool call.** An `agent.custom_tool_use` event. The client runs the tool and replies with a `user.custom_tool_result`.

**`ask` branch.** The code that handles a call whose `evaluated_permission` is `ask` by getting an approval first. In the simple streaming loop for custom tools, this branch sits under `agent.custom_tool_use` and therefore covers custom tools alone. Built-in tools and MCP tools need their own `ask` branch added to that loop.

**`user.tool_confirmation`.** The event that allows or denies a call:

```python
{
    "type": "user.tool_confirmation",
    "tool_use_id": call.id,
    "result": "allow" if approved else "deny",
}
```

**Processed confirmation.** A confirmation that has a `processed_at` value. One without it is only queued, and the server can still drop it. Being processed is no evidence that a person approved the call: a script that can use an API key, a Claude API access token or a self-hosted worker's cloud credentials can send the event for its own call. Keep those credentials away from scripts.

**Decision.** In the reference custom tool loop, the first processed confirmation for a call, whoever sent it. If several exist, the first settles the matter, and an allow ends an approval prompt that is still open.

**Reference custom tool loop.** The asynchronous loop for clients that real users depend on. It answers calls side by side and retries sends that fail.

**`call_tool` and `approved_by_user`.** The two functions that the developer supplies, each taking a tool name and input. The first runs the tool and the second asks the user. For the reference loop, both are written as `async` functions.